**`autoPager()` in the Anthropic Java SDK**

`autoPager()` is a method on a page object in the Anthropic Java SDK. It iterates item by item through all results across all pages and fetches more pages from the Claude API as needed. The result works as an Iterable or as a Stream, shown here for message batches:

```java
BatchListPage page = client.messages().batches().list();

for (MessageBatch batch : page.autoPager()) {
    IO.println(batch);
}

page.autoPager()
    .stream()
    .limit(50)
    .forEach(batch -> IO.println(batch));
```

`IO.println` is JDK 25 style, and earlier JDKs use `System.out.println`.